An airline's crew-rostering team drafts new agent instructions on a branch named `winter-schedule` and wants to try them before merging. The first test run follows the instructions from the default branch, with none of the draft changes.

In Claude Managed Agents, instructions kept as skills under a repository's root `.claude/skills` directory are read from whatever state is checked out when the session starts. The `github_repository` resource that mounts the repository has a `checkout` setting, and it decides that state: a branch or commit named there is used, and the default branch is used when none is named.

To test the draft, the team names `winter-schedule` in `checkout` and starts a session on a cloud sandbox, since self-hosted sandboxes can't mount this resource. A specific commit can be named in place of the branch. The scan happens once, so later pushes to the branch need a new session.